**Q: The host running our Claude apps gateway reaches outside services through a forward proxy. How do I control whether its calls to the identity provider use that proxy?**

The `use_proxy` key in the `oidc` block of `gateway.yaml` controls this, and it requires v2.1.227 or later. When it's enabled, the Claude apps gateway sends its own requests to the identity provider through the forward proxy named in the `HTTPS_PROXY` or `HTTP_PROXY` environment variable, and it honors `NO_PROXY`.

```yaml
oidc:
  use_proxy: true
```

Setting `use_proxy: false` keeps those requests direct. The key is only a switch, so the proxy address itself belongs in the environment variables and not in this field.